The workspace exists and no error appeared, so a developer at a car-rental support platform is tempted to redirect production traffic right away. Her manager asks how they can tell that the setup really worked.

Two checks apply to a new Enterprise Frontier Safeguards (EFS) workspace on Claude Platform. The first is in the Claude Console: on the Workspaces page, she opens the workspace's side panel and reads **Case review by**. It should say **My organization** or **My organization (approved user profiles only)**. The second concerns storage: she confirms that the bucket change has taken effect before any real traffic goes out. Until it has, Sealed Safety Data might be sent to Anthropic-managed storage rather than the company's bucket. Even test requests have a condition, since they wait for Anthropic's approval of the company's first user profile.